The box-office agent of a community theater only needs to look up seat availability, yet its ticket-system key can also issue refunds. The developer reasons that sending the key in headers alone has already contained the risk.

In Claude Managed Agents (beta), setting a vault credential's `injection_location` to `{"header": true, "body": false}` solves a narrower problem. Request bodies are frequently composed from material the agent has read, so a key placed in a body is more exposed than one placed in a header. What the key can accomplish stays unchanged. Code in the sandbox can still use it against every host the credential allows, and the agent can take any action the key permits, refunds included. The fix happens at the ticket system that issued the key: give it only the permissions the agent needs. Such environment variable credentials are unavailable in self-hosted sandboxes.